# Route planning: pipelines that mix Claude Fable or Mythos with other models

Each route below passes one conversation between Claude models. The question is whether the second model can read the first model's thinking blocks, the reasoning that code resends from earlier turns. If it can't, the API drops those blocks for the request without an error.

**Route A: Claude Sonnet 5.5 drafts, Claude Fable 5.1 refines.** The reasoning is dropped. Fable 5.1 and Claude Mythos 5.1 read neither Sonnet 5.5 nor Claude Haiku 5.5. Fable 5.2, Mythos 5.2, Opus 5.6, Opus 5.5, and Sonnet 5.6 read both.

**Route B: Haiku 5.5 starts, Sonnet 5.5 continues.** The reasoning is kept. The opposite order drops it.

**Route C: Fable 5.2 plans, Sonnet 5.6 executes.** The executor lacks the planner's reasoning. Substituting Opus 5.5, Sonnet 5.5, or Haiku 5.5 changes nothing, because these four read no Fable or Mythos 5.2, 5.1, or 5 blocks.

**Route D: Mythos 5.1 hands over to Fable 5.1, later Fable 5.2.** Both steps keep the reasoning, since same-version Fable and Mythos models read each other and newer versions read older ones, including version 5. Returning from 5.2 to 5.1, or from either to 5, drops the newer blocks.

**Route E: Claude Opus 5 to Fable 5 and back.** Fable 5 and Mythos 5 read Opus 5's blocks. On the way back, Opus 5 can't read theirs.

**Route F: Claude Mythos Preview to Fable 5.2.** The reasoning is dropped, as it would be on Fable 5.1. Only Fable 5 and Mythos 5 keep Mythos Preview's reasoning.